The query flow of the Kotlin tutorial client for the Model Context Protocol (MCP) begins with the client getting the tool list from the MCP server. The user's query goes to Claude together with the tool descriptions. Claude chooses which tools, if any, to use and signals each request with a `tool_use` block in its response. The client has the MCP server execute every requested call. It then replays the assistant turn to Claude and sends all tool results in a single message, attaching the tool descriptions again.